**Agents on our self-hosted Claude Managed Agents server name models one way, and our gateway has its own aliases, some of them purely numeric. How do I line them up?**

Use `inference.gateway.model_map`, which is required with `inference.provider: gateway`. Each key is a model ID that agents can name, and each value is the ID that the gateway expects. The map lives only in the server's YAML settings file, because it has no environment variable.

Quote every value, numeric aliases included. The rule is the same as for `inference.headers`, where the server refuses to start on an unquoted value that YAML doesn't read as text, such as `0042`.

```yaml
inference:
  gateway:
    model_map:
      <agent-model-id>: "0042"
```

Replace `<agent-model-id>` with the model ID that your agents use.